`--plugin-dir` is a flag of the `claude` command that starts a Claude Code session with a plugin's folder. It lets an author try a plugin, meaning a packaged set of skills, subagents, hooks and MCP server configs, before sharing it with anyone. For a plugin in a folder named `svg-splitter-review`, the command is:

```
claude --plugin-dir ./svg-splitter-review
```